Dreams is a Claude Platform feature offered as a research preview. On July 10, 2026, its set of supported models grew by two: Claude Fable 5 and Claude Sonnet 5. From that date, either model could be used with Dreams, and the feature still carried its research preview status when the two were added.